Nomura Research Institute (NRI) was formed through a merger of two organizations. One was Nomura Research Institute, Japan's first private think tank, established in 1965. The other was Nomura Computer Systems, which introduced Japan's first commercial computers. According to Anthropic's case study, NRI provides services and solutions across four business segments: Consulting, Financial IT Solutions, Industrial IT Solutions and IT Platform Services.